# Incident review: the branch arrived, the pull request did not

**Summary.** In this illustrative case, a team asked an agent on Claude Managed Agents to fix a typo in a GitHub repository and open a pull request. A new branch with the fix appeared on GitHub. No pull request followed.

**Setup.** The session mounted the code through a `github_repository` resource with a valid `authorization_token`. The agent declared no MCP servers, and the session had no `vault_ids`.

**What worked.** Editing needed only the mounted files. The push ran as `git` through `bash`, and it was authenticated even though the container held no token. Traffic for `git pull`, `git push` and GitHub REST calls against the attached repository passes through an Anthropic-side git proxy, which adds the token once the request has left the sandbox.

**Cause.** The team treated the mount as complete GitHub access. It covers the filesystem and git only. Generating pull requests also requires access to the GitHub MCP server, the source of the `create_pull_request` tool.

**A rejected workaround.** One engineer suggested having the agent find the token and use it in a script. There is nothing to find: the token is never placed in the container, so code running there, agent-written or otherwise, cannot read or exfiltrate it.

**Corrected flow.**

| Step | Mechanism | Credential |
|---|---|---|
| Edit | Files in the mounted repository | None |
| Push branch | `git` through `bash` | `authorization_token`, injected by the git proxy |
| Create pull request | MCP `create_pull_request` | GitHub MCP OAuth credential stored in a vault |

**Actions.** Declare the GitHub MCP server on the agent, and start sessions with the vault listed in `vault_ids`.